**Validating every Claude Code slash command in one run**

To check all command files at once, a script can loop through the `.md` files in `.claude/commands` and apply two validators to each: `validate-command.sh` for file structure and `validate-frontmatter.sh` for frontmatter fields. Failures are tallied in a counter that is printed and then returned as the exit status:

```bash
echo "Failed: $FAILED_TESTS"

exit $FAILED_TESTS
```

The testing-strategies reference of plugin-dev's command-development skill supplies this suite under the name `test-commands.sh`.